# How to recover when plugins or marketplaces are missing in Claude Code

Claude Code gets plugins from marketplaces, which are catalogs you register. Work through these checks when something you expected isn't there.

**1. See whether any marketplace is registered.** If the **Discover** tab of `/plugin` is empty and says `No plugins yet`, or `claude plugin marketplace list` prints `No marketplaces configured` in your shell, there is no catalog to show. Add the official one inside a session:

```text
/plugin marketplace add anthropics/claude-plugins-official
```

**Discover** lists its plugins once the add succeeds.

**2. Check the list before re-adding a declared marketplace.** Marketplaces declared in settings get registered by Claude Code itself. If an add was refused because its source didn't match the `extraKnownMarketplaces` entry of the same name, run `/plugin marketplace list` in a session. Seeing the name there means it's already registered, and nothing needs adding.

**3. Read which directory is missing.** Two similar messages point at different folders:

- `Marketplace directory not found at path: <path>` refers to the marketplace's own directory. For a marketplace added from a local path, the directory was moved or deleted. Put it back, or remove the marketplace and add it again from where it now lives.
- `Plugin directory not found at path: <path>` appears on the **Errors** tab in `/plugin`. It concerns an enabled plugin listed by a relative path, such as `./plugins/my-plugin`, where the marketplace has no directory at that path. Maintainers fix the entry's `source` path or restore the folder. If the marketplace isn't yours, send the message to its owner.